**Our platform team put a gateway between my app and Claude Opus 5.6. It's just plumbing, so it can't affect thinking blocks, can it?**

It can if it rewrites requests. Claude Opus 5.6 has preserved thinking, so any request that sends thinking blocks back gets a prefix check. The check fails when `system`, `tools`, or an earlier message changed after a block was produced, or when a block between others was left out or moved.

Append-only code in your app (unchanged assistant turns, fixed `system` and `tools`, updates at the end) is sufficient only when nothing alters the request in transit. Compare what the gateway sends with what your app sent. Do the same for any library or proxy that your requests pass through.